An aquarium's developer is translating error messages for the staff who maintain its feeding-schedule plugin, and she wants one sentence for each way the automatic check can break down.

In the Plugins API on Claude Platform, that check is the content scan. When `content_scan.status` is `errored`, `reason` takes one of four values:

| `reason` | Meaning |
| --- | --- |
| `scan_invalid_archive` | The scan refused the version's archive or could not process it. |
| `scan_did_not_finish` | The scan did not finish, or its result is no longer available. |
| `scan_unavailable` | The scan could not run, or its result is unavailable at the moment. |
| `null` | A compliance configuration, such as customer-managed encryption keys or zero data retention, prevented the scan. |

She writes four messages, treating `null` as a case with its own meaning. Requests that send the `ce-plugins-2026-09-01` beta receive these values with hyphens in place of underscores.